**Q: If a Claude Managed Agents custom tool call comes through as denied, I should send back an error result so the agent knows, right?**

No. When an `agent.custom_tool_use` event has an `evaluated_permission` of `deny`, your application must neither run the tool nor answer the call, so no `user.custom_tool_result` goes out for it, including an error message.

Read `evaluated_permission` before your handler does anything else with the event. The other value that needs care is `ask`: confirm the call first, and run the tool only after that. For a custom tool that runs your test suite, an `ask` means confirmation precedes the test run, and a `deny` means the tests never start. This holds when you handle these events in PHP through the SDK's beta `$client->beta->sessions->events` methods.